`KIT_MODEL=fake` selects the offline stand-in model in the support-desk example of anthropics/single-agent-loop-kit. Run from `single-agent-loop-kit/examples/support-desk`, the smoke variant uses it to check the plumbing:

```bash
KIT_MODEL=fake python3 evals/run_eval.py --variant smoke
```

Python 3.10 or newer is the only requirement; there is no key, no install and no spend. The run should end with `19 tasks ran on the offline stand-in model, 0 harness errors. The plumbing works.` Because the stand-in follows keyword rules, the run gets no score.